`id` is the path parameter of the Claude Tag Update Slack Workspace endpoint in the Claude API (beta). It is a string that holds the workspace's identifier, and it starts with `slws_`. The value replaces `{id}` in `POST /v1/organizations/claude_tag/slack_workspaces/{id}` and selects which Slack workspace has its stored Claude Tag settings changed by the request.